For a support router built on Claude, adaptation speed describes how fast the model copes with new ticket categories or with changes in ticket patterns. The test is to introduce ticket types it has not handled before and measure the time until accuracy on them becomes satisfactory. More than 90 percent is one example of a satisfactory level. The aim is to get there within 50–100 sample tickets.